`log_level` accepts four values in the Claude Enterprise MCP tunnel stack: `debug`, `info`, `warn` and `error`. When the field is absent, `info` applies. It's one of the proxy settings, so it configures `mcp-proxy` and not a forward proxy. Helm installs place it under `gateway.config` in `values.yaml`, as shown here, and Docker Compose installs place it in `config/mcp-proxy.yaml`.

```yaml
gateway:
  config:
    log_level: warn
```